`max_tokens` is the maximum token count in a basic Messages API request, sent alongside a model and a list of messages. The Anthropic Python SDK shows all three in a call to Claude Opus 5.6:

```python
message = client.messages.create(
    model="claude-opus-5-6",
    max_tokens=1024,
    messages=[{"role": "user", "content": "Hello, Claude"}],
)
```

TypeScript and Ruby use the same `max_tokens` spelling. C# and Go write `MaxTokens`, PHP writes `maxTokens`, and Java calls `.maxTokens(1024)` on `MessageCreateParams.builder()`.